On the Message Batches API, Claude Platform does the retrying when a workspace's customer-managed key (CMEK) sits in a key management service that can't be reached. A CMEK is the encryption key you hold in your own service. You don't have to retry those requests by hand. The help is bounded, though: retries continue until the key becomes available or the batch expires, so an outage that outlasts the batch ends them.